`"metadata": null` does not clear a session's metadata in Update Session, the beta Claude Managed Agents endpoint on Amazon Bedrock (`POST /anthropic/v1/sessions/{session_id}`). The service either ignores the null or fails the request with a 400 error and saves nothing, so the whole field should not be set to null. Clearing is done by setting each key to null. For a session whose only key is `foo`:

```json
{"metadata": {"foo": null}}
```